**Runbook: slow replies after switching to Claude Sonnet 5.6**

Use this runbook when a Messages API service that ran without thinking on an earlier model feels slow on `claude-sonnet-5-6`. Thinking takes time, and Claude Sonnet 5.6 can't turn it off. Move to the next stage only when the current one fails to reach your target.

**Stage 0: confirm the workload type.** For chat and support, the recommendation is to test before migrating, since replies can start later. Classifiers and coding, agent and document workloads are recommended to move.

**Stage 1: set effort to `low`.** Effort is the only request parameter that governs the amount of thinking, so don't search for another setting. In Python:

```python
output_config={"effort": "low"}
```

At this level Claude Sonnet 5.6 can skip thinking on simpler requests. It also checks its work less, so review output quality along with timing.

**Stage 2: prompt the model to think less.** Expect a possible drop in quality, above all on tasks that need reasoning.

**Stage 3: run Claude Sonnet 5.5 with thinking off.** This is the last resort, for when neither earlier stage is fast enough. If you came from Claude Sonnet 5.5, stay on it. If you came from Claude Sonnet 5, 4.6, 4.5 or 4, or from Claude Haiku 5.5 or 4.5, use the off setting of Claude Sonnet 5.5, which is `"between_tools"` instead of `"disabled"`:

```python
client.messages.create(
    model="claude-sonnet-5-5",
    max_tokens=4096,
    thinking={"type": "between_tools"},
    output_config={"effort": "high"},
    messages=[{"role": "user", "content": "..."}],
)
```